After moving to a replacement laptop, a sales engineer opens Claude Desktop on third-party (3P) and looks for last month's conversation about a pricing proposal. It isn't there, so he asks the help desk to pull it from the server.

The help desk has no server copy to pull. In Claude Desktop on 3P, the history of Chat conversations is stored on the user's device. Nothing is synced to a server, and there is no server-side index of past conversations. The place to look is the old laptop.

Local history does not mean that the content stays on the device while he chats. Chat conversations run against the inference provider that his organization configured. What Claude reads, such as an attached proposal, becomes part of the conversation, and the conversation goes to that inference provider.